An Android developer opens the terminal pane in Android Studio, starts the Claude Code CLI, and tries to write a prompt with several paragraphs. Shift+Enter gives him no new line, and he has spent half an hour searching the IDE's preferences for a fix.

He can stop looking. Shift+Enter for a newline in Claude Code is not available in JetBrains IDEs such as PyCharm and Android Studio. The same holds for gnome-terminal and for Windows Terminal before 1.25.

In these terminals he has two alternatives that need no setup. Pressing Ctrl+J inserts a line break. Typing `\` and then pressing Enter does the same. Plain Enter continues to submit the message. A Windows user in a similar spot should note the version boundary: in Windows Terminal 1.25 or later, Shift+Enter works without setup.